Does anything extra get stored while a slow Claude tool call waits for its outcome? Without a message thread, the feature itself stores nothing additional. On a message thread the answer changes: threads are not eligible for zero data retention (ZDR), and the thread's retention reaches every part of the conversation, running calls too. These rules describe async tools on the Messages API, a feature available on select models that is ZDR eligible, subject to restrictions for Covered Models.